A pet supply retailer, Amara, wants current stock figures for thirty products in her Shopify store, and she assumes that one request will return them all. The inventory-planner skill in Anthropic's Small Business plugin describes the call differently: Shopify's `get-inventory-levels` takes one `productId` per call. For that reason the skill loops over the products that the run needs, making a separate call for each. For Amara's thirty products, that means thirty calls to `get-inventory-levels`, each with its own `productId`. The data that the skill is after is inventory levels per variant per location, and it points to `../../../shared/connector-call-shapes.md` as the reference for this call.